**Token's about to expire. Is there a special rotation call for self-hosted servers?**

I searched for a separate self-hosted API for swapping a repository's access token and came up empty.

**Answer:** You don't need a separate one. The requests in the Claude Managed Agents "Accessing GitHub" guide (https://platform.claude.com/docs/en/managed-agents/github) work on a self-hosted Claude Managed Agents server, token rotation included. The same goes for attaching a repository from your client: add a `github_repository` resource with the HTTPS URL and an access token when you create the session.

What's specific to self-hosting is the server's settings file. The repository's host must be listed under `git.allowed_hostnames`, because sessions can use only the Git hosts that you allow.